Priya, a backend developer at a logistics startup, has used an AI coding tool from Anthropic for a few weeks. She can hand it background on a bug, read over what it proposes, and get a commit landed. Her team still reaches for it only now and then, and she wants training that starts past the basics.

Anthropic's on-demand webinar "Claude Code Advanced Patterns: Subagents, MCP, and Scaling to Real Codebases" is aimed at developers in her position. It assumes the viewer has completed first tasks with Claude Code and already knows how to give it context, review its output, and land a commit. From there it covers what comes next: the patterns that separate teams using Claude Code occasionally from teams that have made it part of how they ship every day. The webinar is listed on claude.com at https://claude.com/resources/webinars/claude-code-advanced-patterns.